`query`, imported from `@anthropic-ai/claude-agent-sdk`, runs a custom tool in the TypeScript Claude Agent SDK. It takes a `prompt` and an `options` object, where `mcpServers` registers the in-process MCP server and `allowedTools` pre-approves the tool by its fully qualified name. Loop over the messages with `for await` and log `message.result` on a successful result. In the example, `weatherServer` was created with `createSdkMcpServer` and contains `get_temperature`.

```typescript
import { query } from "@anthropic-ai/claude-agent-sdk";

for await (const message of query({
  prompt: "What's the temperature in San Francisco?",
  options: {
    mcpServers: { weather: weatherServer },
    allowedTools: ["mcp__weather__get_temperature"]
  }
})) {
  if (message.type === "result" && message.subtype === "success") {
    console.log(message.result);
  }
}
```